To recognize a continued turn in the TypeScript Agent SDK, look at its result or at certain reply frames. After a restart interrupts a turn and Claude Code continues it under `CLAUDE_CODE_RESUME_INTERRUPTED_TURN`, the result is marked whether it succeeded or failed, and whether or not it echoes your message's `uuid` in `user_message_uuid`. Among reply frames, the marked ones are those that have `user_message_uuid`. The marker in both places is the `resume_reason` field, which needs Agent SDK v0.3.268 or later.